Channel names on the MCP Contributor Discord, the server for Model Context Protocol (MCP) contributors, follow a pattern. `#general` carries project-wide discussion. `#<name>-wg` belongs to a working group and `#<name>-ig` to an interest group, with one channel for each group. `#<lang>-sdk-dev` is the form used for each SDK. Other projects have a channel of their own, such as `#inspector-dev`.